# RNA Velocity and the Case for veloVI

RNA velocity is a way of estimating the future state of cells. It works by modeling two forms of RNA. Unspliced RNA is newly transcribed and still contains introns. Spliced RNA is mature mRNA from which the introns have been removed. The ratio of unspliced to spliced RNA for a gene indicates whether that gene is being upregulated or downregulated.

Anthropic's knowledge-work-plugins repository on GitHub covers this analysis in the scvi-tools skill of its bio-research plugin. The skill includes a reference file, `rna_velocity_velovi.md`, devoted to veloVI, which the file describes as a deep learning approach that improves upon traditional velocity methods. Its workflow begins with four imports:

```python
import scvi
import scvelo as scv
import scanpy as sc
import numpy as np
```

The reference names velocyto and scVelo as the traditional methods and lists three limitations: they assume a steady-state or dynamical model, they are sensitive to noise, and they don't handle batch effects. According to the reference, veloVI addresses these through probabilistic modeling, better uncertainty quantification and integration with the scVI framework.

One product of a veloVI analysis is latent time, which the reference treats as pseudotime derived from velocity. Once the values have been stored in `adata.obs["veloVI_latent_time"]` on the AnnData object `adata`, they can be shown by coloring a UMAP embedding with the viridis color map:

```python
sc.pl.umap(adata, color="veloVI_latent_time", cmap="viridis")
```